The `attachments` slot exists in two places in a Claude app eval produced by `/claude-api build-eval`. On a row of `results.jsonl`, the per-case results file, it references input artifacts. On a turn of `traces/<id>_rep<k>.json`, the per-case transcript, it references output artifacts. The images, screenshots or generated files themselves are saved as sidecar files, meaning separate files, and the structured reference lets the eval report show them inline.